**"Work in a folder" in Cowork**

"Work in a folder" is the option in the Cowork chat bar that gives Claude access to a folder of local files. The setup goes in this order:

1. Download Claude Desktop.
2. Start a Cowork session.
3. Select **Work in a folder** in the chat bar.
4. Choose the folder that holds the relevant files.

For vendor onboarding, that folder contains the vendor tracker, the contract templates and the vendor details.